A mobile developer on an old Claude Code install keeps hitting `thinking.type.enabled is not supported` through her company's LLM gateway, the proxy that forwards requests to the model provider. Her teammate uses the same gateway and model and never sees it.

The Claude Code version explains the difference. Before v2.1.121, Claude Code didn't retry this rejection, so the error reached the developer. From v2.1.121, when a `400` says the `thinking.type` value `enabled` or `adaptive` isn't supported, Claude Code retries once with the other type and keeps the `thinking` field in the request. Later requests to that model keep the switched type until Claude Code exits. She should update to v2.1.121 or later. The gateway should forward the upstream's `400` body unmodified, since most of Claude Code's retries depend on the error's wording.